**Q: I set `ANTHROPIC_SESSION_ID` to `work.id` in my Python launcher and also pass my API key so the worker can log in. Is that right?**

Both need fixing. In Claude Managed Agents (beta), the Python SDK poller yields `BetaSelfHostedWork` items (from `anthropic.types.beta.environments`). `work.id` identifies the work item, and the session ID is `work.data.id`:

```python
env = os.environ | {
    "ANTHROPIC_WORK_ID": work.id,
    "ANTHROPIC_SESSION_ID": work.data.id,
    "ANTHROPIC_WORK_SECRET": work.secret or "",
}
```

Forward those three into the sandbox by name, along with `ANTHROPIC_ENVIRONMENT_ID` and, only when the host sets it, `ANTHROPIC_BASE_URL`. Your API key and the environment key never go in. The worker inside authenticates with the per-session secret.